A team on a Claude Team or Enterprise plan can have Claude present in its Slack channels and reach it there as @Claude. Those two plans are the ones that Anthropic's On-Call Kit lists for this feature in its TAG-SETUP.md guide, which prepares a team to use Claude in an on-call channel. The name for this Slack-resident @Claude is Claude Tag.